An unconfigured Claude API client in Python already has limits in place. The Anthropic Python SDK gives each request a 10-minute timeout, and it performs 2 automatic retries on retryable failures. A developer who finds ten minutes too long adjusts `timeout`. One who wants a different number of retries adjusts `max_retries`. The client below changes both, to 20 seconds and no retries:

```python
import anthropic

client = anthropic.Anthropic(timeout=20.0, max_retries=0)
```